**A teammate's terminal snippet for a Managed Agents stream contains `event_deltas%5B%5D`. Typo?**

It's deliberate. `%5B%5D` is the percent-encoded form of `[]`, so `event_deltas%5B%5D` is the same `event_deltas[]` query parameter that turns on live previews (incremental assistant text) for a Claude Managed Agents stream connection.

The encoding matters because bare, unquoted `[]` is a glob pattern in a shell. There are two fixes, and either is enough: encode the brackets or quote the URL.

```
Encoded:  /v1/sessions/{id}/events/stream?event_deltas%5B%5D=agent.message
Quoted:  '/v1/sessions/{id}/events/stream?event_deltas[]=agent.message'
```

Your teammate picked the first. The same care applies to the thread stream URL, `/v1/sessions/{sid}/threads/{tid}/stream`, which accepts that parameter as well.